**Receiving a user's raw video frames in a Windows Zoom app**

Getting raw frames from the Zoom Video SDK takes a resolution, such as `ZoomVideoSDKResolution_720P`, and a delegate object that you write by implementing `IZoomVideoSDKRawDataPipeDelegate`. Both are passed to `subscribe` on the user's video pipe, and the same delegate is passed to `unSubscribe` to end the frames.

```cpp
// VideoRenderer implements IZoomVideoSDKRawDataPipeDelegate
VideoRenderer* renderer = new VideoRenderer();
IZoomVideoSDKRawDataPipe* pipe = user->GetVideoPipe();
pipe->subscribe(ZoomVideoSDKResolution_720P, renderer);
pipe->unSubscribe(renderer);  // stops the frames
```

The partner-built Zoom plugin in Anthropic's knowledge-work-plugins GitHub repository calls this self-rendered path the Raw Data Pipe.